When recent turns survive a cut, a summary written by client code, or a pause after threshold compaction, their reasoning no longer passes the prefix check on Claude models with preserved thinking, such as Claude Fable 5.1. A developer can strip the `thinking` and `redacted_thinking` blocks from those turns while retaining everything else in them. Or the API can discard the blocks: set `thinking.block_binding.prefix_mismatch_behavior` to `"drop_block"` (beta header `thinking-binding-controls-2026-08-01`) on each request carrying those turns. The cost is the same in both cases. That thinking is unavailable to Claude, and output token counts can rise.